Registration in bulk, tagging and chat retrieval each have a named tool in the Livestorm plugin for Claude: `livestorm_bulk_register_people`, `livestorm_assign_tag` and `livestorm_list_chat_messages`. For looking people up, the plugin's Claude marketplace listing shows `livestorm_get_person` and `livestorm_list_people`, the event-level pair `livestorm_get_event_person` and `livestorm_list_event_people`, and the session-level `livestorm_get_session_person`. Together these are the eight Livestorm tools for people, tags and chat.